Lower effort and thinking off are the two Claude API latency levers for a workload where thinking accounts for most of the output. Effort can be set per message where turns differ from one another. Turning thinking off entirely is the steeper of the two trades. Both exchange capability directly for speed, so measure the typical wait and also the slow tail, meaning the slowest tasks.